Adjusting how thinking is displayed will not let a Claude API application get usable output ahead of the thinking. Whenever the model thinks first, text or a tool call follows only once that thinking has finished, under any display setting, and a display setting may push the first text later. The moment when the first text or the start of a tool call arrives is what Claude API latency work calls first visible output.